Lena wrote a skill for reviewing rental contracts. Her checks that it stays quiet when it should all pass, yet users complain that it loads when they merely ask to email a contract to a tenant. Her negative tests were about recipes and travel.

For Agent Skills, the negative test cases worth the most are near-misses: queries that have keywords or concepts in common with the skill but really need something else. These should-not-trigger queries reveal whether the `description` is precise or simply broad. A recipe question shares nothing with a contract skill, so it can't expose that weakness. Lena should add prompts that mention contracts, tenants or leases while asking for a different job, such as sending or renaming the file, label them as ones that shouldn't trigger, and tighten the description if the skill loads.